Elena's logistics startup runs a Python Claude Agent SDK agent on one virtual machine, with conversations saved in a volume mounted at `/data`. Traffic has grown, and she plans to spread the agent over several hosts. Her first idea is a nightly job that copies the folder between machines.

A session is one conversation: the prompt history, tool calls and results that the SDK writes to disk so it can be resumed later. A `/data` volume mount is fine for keeping sessions on a single host and on Modal. Multi-host production calls for a `SessionStore` adapter instead, which mirrors transcripts to shared storage such as S3, Postgres or Redis.

Elena should keep writable local disk in each container. `SessionStore` is a mirror, so the local write always happens first, and a failed mirror emits `mirror_error` without interrupting the agent.